One uncaught tool error can damage a whole async tool conversation on the Claude Messages API. If a quick tool such as `list_packages` raises and the loop dies, the program loses the response that Claude just gave and the late results from background calls that it was ready to send. The calls behind those results are left `running`, so a later resend may hit the `unexpected tool_use_id` error. A slow tool that fails to start carries the same risk. The remedy is to catch the error, keep looping, and answer the call with a `tool_result` whose `status` is `failed`.